`updatedToolOutput` is a field of `PostToolUseHookSpecificOutput`, the output type for PostToolUse hooks in the Claude Agent SDK for Python. Version 0.1.74 added it so that a post-tool hook could replace a tool's output before that output reaches the model. The replacement works for any tool and is not limited to MCP (Model Context Protocol) tools.